# Windows and Claude Desktop SSH sessions: questions and answers

An SSH session lets Claude Desktop on your computer drive Claude Code on a remote machine. Windows can be at either end of that connection, and each end has its own rule.

**Which SSH client does Desktop normally use?**
It runs your computer's `ssh` program, which brings in your SSH config, keys, SSH agent, and jump host. Some cases on Windows are the exception.

**What happens in those Windows cases?**
If your computer runs Windows and you sign in with a Claude account, Desktop can connect with its own built-in SSH client. This can occur, for example, when Desktop came from the Microsoft Store.

**My Windows PC needs `ProxyJump` to reach the server. What do I do?**
Connect through Microsoft's OpenSSH client. The same answer applies to Kerberos and to SSH certificates set with `CertificateFile`.

**The remote machine is the one running Windows. Does my task continue when the connection closes?**
It does when the machine runs Microsoft's OpenSSH Server 9.5. With a different version or a different SSH server, stay connected in Desktop while the task runs, unless you know that the server lets a program outlive the connection that launched it.

**With OpenSSH Server 9.5, can the task still stop?**
Yes. The task can carry on when you close your laptop, lose your network, or quit Desktop, but a restart of the remote machine stops it. Archiving or deleting the session while Desktop is connected stops it too.